**Why one organization of an approved company can't use EFS yet**

Company approval doesn't reach every Claude Platform organization automatically. An organization stays unable to use Enterprise Frontier Safeguards, Anthropic's beta program, for as long as it has no connection to the company in the Verification Portal. When the company chooses a brand-new organization instead of an existing one, it usually comes into existence as the EFS terms are accepted. The setup action that makes an existing organization's connection is called linking.